**The single permitted use of EFS inputs and outputs**

Model training and classifier training are both ruled out as uses of a customer's inputs and outputs, Anthropic states, once Enterprise Frontier Safeguards (EFS) is live with that customer's own bucket. The data serves one purpose: automated safety monitoring, which checks for misuse patterns that span many requests. Anthropic words this EFS guarantee as "We never train on your data."